Before launch, a backend engineer named Olu reviews the server behind a customer dashboard that signed-in users will open inside Claude. He wants a checklist for protecting their data.

For a website embedded in an MCP App, the site's server should do all four of these:

1. Send a `frame-ancestors` directive in the `Content-Security-Policy` header to restrict which pages can frame the site.
2. When a request relies on the session cookie to change data or open a WebSocket, accept it only if its `Origin` header is the site's own origin.
3. Refuse a request that relies on the session cookie when `Sec-Fetch-Site` is `cross-site`, unless `Sec-Fetch-Mode` is `navigate` or `Origin` is the site's own origin.
4. Return `Cache-Control: no-store` with every response that contains the user's data, scripts and style sheets included.